**Q: We're on modest hosting, and aggressive bots have slowed us down before. Does Anthropic do anything to keep its crawling from hammering a site?**

One of Anthropic's stated principles for data collection is that its crawling should not be intrusive or disruptive. It pursues minimal disruption in two ways. The first is being thoughtful about how quickly it crawls the same domains. The second is respecting Crawl-delay where appropriate. Crawl-delay is a non-standard extension to robots.txt that site owners use to limit crawling activity.

So part of the restraint comes from Anthropic's own pacing, and part is something you can request by adding a Crawl-delay line for a bot such as ClaudeBot to your robots.txt file.